The Compliance API's Download Code Artifact Content endpoint can stop a response body early after the `200` status has already been sent. An error during the download does this, for example when a file stored compressed is too large once decompressed. Running past a time limit does too, so a large ZIP archive can end early on a slow connection. For a single file with no `Content-MD5` header, the only sign is a transfer that aborts before its last chunk. Treat such a download as failed.